Claude in Chrome can look for the best price once a product has been chosen. It checks multiple retailers and finds the lowest current price for that item. After a laptop comparison, for example, the user might write: "I think I want the MacBook Pro. Can you check a few sites and find where it's cheapest right now?" The browser extension is available to all paid plan subscribers.